Can the server return just the people who have burned through four-fifths of their allowance? A developer at an event ticketing firm would like that, to keep a reminder bot small.

It cannot. The Spend Limits API, available only to Claude Enterprise organizations, has no server-side filter on the ratio of `period_to_date_spend` to `amount`, so the bot has to do the comparison. `GET /v1/organizations/spend_limits/effective` supplies both numbers on each member's row: `amount` is the cap and `period_to_date_spend` is what has been spent in the period so far.

After fetching rows with an Enterprise Admin API key that has `read:spend_limits`, the bot computes `period_to_date_spend / amount` for each positive cap and flags results at or above its threshold, 80 percent here. A `null` cap means unlimited, while `"0"` means included usage only and counts as at the limit.